# The Artifact tool in the TypeScript Agent SDK

An artifact is a page that is published from a local file and hosted online. In the TypeScript Agent SDK (`@anthropic-ai/claude-agent-sdk`), the built-in tool named `Artifact` handles these pages, and the `ArtifactInput` type describes its arguments. The tool has two jobs, selected by `action`: it publishes a local `.html` or `.md` file, or it lists artifacts that are already published.

Publishing is the default. An input with no `action` behaves like one with `action: "publish"`, and both need `file_path`.

```typescript
const firstPublish: ArtifactInput = {
  file_path: "report.html",
  title: "Weekly signups",
  icon: "chart",
};
```

Here `title` supplies the name shown in the browser tab and the gallery, and it does so when the HTML file lacks a `<title>` tag. `icon` picks the browser-tab icon with a single short generic word such as `chart` or `map`. Claude sends `icon` the first time it publishes a page and leaves it out of updates, so the stored icon stays. The `favicon` field is deprecated, and Claude does not send it. Adding `url` turns the call into an in-place update of that existing artifact, where a call without it creates a new one.

Listing uses `action: "list"`, and the only fields allowed beside it are `limit` and `scope`. The default scope, `"mine"`, covers artifacts the user owns. `"shared"` covers those that other people shared with the user, and `"all"` combines the two.

Two restrictions apply. Although the types are exported, Agent SDK sessions have the tool off by default. Publishing also depends on meeting every availability condition for artifacts, and a session authenticated with an API key does not meet them.